**Our Organization Admin and our billing person seem to have access to every Workspace in the Claude Console, though I never added them. Can I take them out of some?**

No. That access comes with their organization roles. In the Claude Console, each Organization Admin automatically becomes a Workspace Admin on every Workspace. People with the Organization Billing role automatically get to see cost, usage and limit values for all Workspaces, and they can be upgraded to the Organization Admin role. Because these permissions are granted automatically across all Workspaces, organization members who hold the Admin or Billing role cannot be removed from a Workspace.